The sign-up flow at a veterinary-clinic scheduling vendor finishes by recording that a new clinic group qualifies for having no request data kept. This week the final call came back with a `400`, although the same code and the same list ID worked last month.

On the Claude API, that call marks an end customer as eligible for zero data retention (ZDR). It sets `efs_edc_20261119` on the user profile and names the `elst_` ID of the eligibility list version used for matching. Anthropic can retire a version, and a retired ID returns `400`. Swapping in a newer ID isn't the whole fix: the vendor matches the clinic group against the newest version again, then marks it with that version's ID under the `platform-efs-attestation-2026-11-05` beta.

A missing beta header, an unpublished ID, or no access to the list also return `400`, so those causes are worth ruling out.